Three SSM parameters are removed when the agent's state is wiped in the Long-Horizon Coding Agent Demo, the unmaintained repository Anthropic built for AWS re:Invent 2025. All share the `/claude-code/` prefix:

```
/claude-code/current-issue
/claude-code/session-id
/claude-code/infra/deploy-state
```

The command that clears them, along with deleting generated code and emptying the screenshots and previews buckets, is `make reset`, the target for starting the agent fresh.